An engineer writing a command-line shopping calculator wants the terminal to print a short version of Claude's reasoning, then the result, each under its own label and without waiting for the whole reply.

The Claude API's Python SDK handles this by streaming thinking summaries. The request sets `display` to `"summarized"` in the `thinking` field, and one loop handles the events:

```python
client = anthropic.Anthropic()
prompt = "A $120 jacket is 25% off. What do I pay with 8% tax?"

with client.messages.stream(
    model="claude-opus-5-6",
    max_tokens=16000,
    thinking={"type": "adaptive", "display": "summarized"},
    messages=[{"role": "user", "content": prompt}],
) as stream:
    for event in stream:
        match event.type:
            case "content_block_start":
                print(f"\n[{event.content_block.type}]")
            case "content_block_delta":
                delta = event.delta
                match delta.type:
                    case "thinking_delta":
                        print(delta.thinking, end="", flush=True)
                    case "text_delta":
                        print(delta.text, end="", flush=True)
```

Each `content_block_start` event prints the block type as a label. The `end="", flush=True` arguments put each piece on screen immediately, without adding line breaks. On Claude Opus 5.6, the summary arrives after the reasoning ends, so it prints after a pause.